"How people are using Claude Cowork" is an article published by Anthropic about Claude Cowork, its product that brings Claude Code's agentic capabilities to Claude's chat interface. Drawing on a sample of Cowork sessions from May 2026, the article reported that roughly half of all usage was "the work around the work." Anthropic used that phrase for tasks that appear across a broad swath of jobs yet are rarely any one person's core responsibility.